**Moving a Bedrock Claude call from global to regional: add a prefix or swap it?**

*We currently use `global.anthropic.claude-opus-4-6-v1` on Amazon Bedrock's `bedrock-runtime` endpoint. To go regional I assumed I'd stick `us.` on the front, and that any geography code works for any model. Right?*

Both assumptions need adjusting. First, the regional prefix takes the place of `global.`, so your ID becomes `us.anthropic.claude-opus-4-6-v1`. That change sends the request to a regional endpoint (CRIS), which routes traffic through a specific geographic region.

Second, the prefix has to be one that your particular model takes. Regional prefixes are named for their geography, such as `au` for Australia and `jp` for Japan, and which endpoint types are offered is set per model. Check the prefixes listed for the exact Claude model you call before you make the swap.